Dev runs the help desk for a regional logistics company and wants Claude to point employees to his team when they have questions about seats. He is an ordinary member of the company's Claude organization and wonders whether he can arrange this himself.

What he wants is the internal help contact, the person or team inside an organization whom members contact about access, seats, and features the organization manages. Two conditions apply. The setting is available on Claude Team and Enterprise plans, and it is configurable by Primary Owners and Owners. Dev's company is on the Team plan, so the plan qualifies, but he needs to ask a Primary Owner or an Owner to make the change. That person enters the help desk's address in the Email field of the Internal help contact section, optionally adds a name, and clicks "Save changes."